Missing prompts and responses in exported Claude API spans don't necessarily mean that the OpenTelemetry destination has the wrong setting. The destination can show **Full content** and the spans can still lack that text. The explanation to look for is at the organization level: find out whether your organization has a data-handling restriction with Anthropic under HIPAA or FERPA, since either might account for the gap.